# Questions and Answers: Tools and Compaction in Claude Code

**What is a tool in Claude Code?**
A tool is a capability that Claude Code can call while working on a task. Reading files is one example and searching the web is another, and there are any number of other capabilities.

**Why do tools matter so much?**
Agents are built on them. A typical AI assistant is limited to text in and text out. Tools give Claude Code the means to decide when executing code would bring a task nearer to completion.

**Does the user have to say which tool to call?**
Claude Code works that out through semantic understanding. It uses the same understanding for two decisions: the moment to call a tool, and the way to use what the tool returns.

**Where do file contents and command outputs go?**
They go into the context window, the space that sets how much Claude can store and reference, alongside the conversation itself.

**What happens when the context window fills up?**
Claude Code compacts the conversation. Compaction means identifying material that can be dropped or shortened into a summary, which brings the window back down to a usable size.

**Must the user choose what is removed during compaction?**
No. When the limit is reached, Claude Code determines automatically what to remove or summarize.